GenerativeAgent, the automated customer service product from ASAPP, improved significantly after the switch to Claude in Amazon Bedrock, according to Anthropic's case study of ASAPP. The study reports that Claude delivers a 25-40% boost in key business outcomes in production compared to other AI models. The figure is a range because the result varies by use case, and the study does not name a specific Claude model version.